The bash and text editor tools on the Claude API are defined by Anthropic but executed by the client. When Claude emits a `tool_use` block for either one, the calling application has to handle it locally. Web search and code execution are also Anthropic-defined, and the server runs those. In the Anthropic Go SDK, all four are declared the same way, through `ToolUnionParam`, so the declaration alone does not reveal where a tool runs.